**Q: What gets checked before the pitch-deck skill in anthropics/financial-services hands back a finished deck?**

The skill ends with a Final Quality Checklist to verify before the populated PowerPoint template is delivered. It has five parts:

- **Data Accuracy** covers figures, calculations, time periods and company names.
- **Content Mapping** covers populated sections, leftover `[bracket]` text and footnotes.
- **Formatting** covers contrast, real table objects, sizing, bullets, fonts, overflow and leftover placeholder boxes.
- **Template Compliance** covers instruction boxes, template colors and fonts, the logo and production formatting.
- **Final Step** is a recommendation that the user validate the file in Microsoft PowerPoint before distribution.

This skill belongs to Anthropic's Pitch Agent plugin and is meant for filling existing investment banking templates, not for creating presentations from scratch.